`starting_at` and `ending_at` set the range of a read in Anthropic's Usage and Cost Analytics API, and a realized-rate calculation (cost divided by tokens) constrains both. Each should fall on a UTC midnight. In addition, `ending_at` has a ceiling: `GET /v1/organizations/analytics/cost` and `GET /v1/organizations/analytics/usage` each return a `data_refreshed_at` value, and the range must end at or before whichever of the two is earlier. The same range then goes on both reads.